# Code review: the resource picker in an MCP host

The change adds TypeScript helpers for a host application that shows items from Model Context Protocol (MCP) servers, using the 2026-07-28 schema.

```typescript
const label = (item) => item.name;
const tokens = (resource) => resource.size;
const ICON_TYPES = ["image/svg+xml"];
```

The test fixture is this `Resource`:

```json
{"uri": "file:///project/README.md", "name": "README.md",
 "title": "Project Documentation", "mimeType": "text/markdown",
 "annotations": {"audience": ["user"], "priority": 0.8,
                 "lastModified": "2025-01-12T15:00:58Z"}}
```

**Labels.** The picker prints "README.md", but `name` is meant for programmatic or logical use. The human-readable label is `title`, which is designed for end users who may not know the domain's jargon. Fall back to `name` only when `title` is missing.

**Tools.** The same helper also labels tools, and `Tool` is the one exception to that fallback. For a tool without a `title`, `annotations.title` should win over `name` if it is present.

```typescript
const resourceLabel = (r) => r.title ?? r.name;
const toolLabel = (t) => t.title ?? t.annotations?.title ?? t.name;
```

**Size.** The function `tokens` misreads the field. `size` counts bytes of raw content, taken before base64 encoding or any tokenization. A host can show it as a file size or use it to estimate context window usage, but it is not a token count. It is also optional, and the fixture has none, so handle the missing case.

**Icons.** A client that renders icons MUST support `image/png` and `image/jpeg` (including `image/jpg`). The list here has neither. `image/svg+xml` and `image/webp` are at the SHOULD level, and SVG requires security precautions.

```typescript
const ICON_TYPES = ["image/png", "image/jpeg", "image/jpg",
                    "image/svg+xml", "image/webp"];
```